While debugging a travel-booking agent, Ingrid can't tell whether it really called the flight service or answered some other way. The service is connected to the Claude Agent SDK as an MCP (Model Context Protocol) server, and she wants a log line for each call.

MCP tool calls appear in assistant messages as content blocks whose name starts with `mcp__`. Inside her loop over `query()` messages, the TypeScript check is:

```typescript
if (message.type === "assistant") {
  for (const block of message.message.content) {
    if (block.type === "tool_use" && block.name.startsWith("mcp__")) {
      console.log("MCP tool called:", block.name);
    }
  }
}
```

The Python version is:

```python
if isinstance(message, AssistantMessage):
    for block in message.content:
        if hasattr(block, "name") and block.name.startswith("mcp__"):
            print("MCP tool called:", block.name)
```

TypeScript reads the blocks from `message.message.content`, while Python reads them from `message.content` on an `AssistantMessage`.